As coding agents become very good at writing code, they also need to improve at work beyond it. That reasoning explains why one skills-registry builder regards non-coding agent skills as some of the best, most novel use cases. He reported having seen skills for law, marketing and sales, and for any process a person wants embedded into an agent. The builder is Andrew Qu, Chief of Software at Vercel and creator of skills.sh, speaking with Anthropic.